**`ActionLogEntry` interface**

`ActionLogEntry` is the TypeScript record of an action execution in the Claude Agent SDK email-agent demo. Entries are stored in `.logs/actions/` to form an audit trail. Each holds a timestamp, the IDs of the instance, template and session, the parameters, the handler's result and the duration in milliseconds. `error` is an optional string.

```typescript
export interface ActionLogEntry {
  timestamp: string;
  instanceId: string;
  templateId: string;
  sessionId: string;
  params: Record<string, any>;
  result: ActionResult;
  duration: number; // milliseconds
  error?: string;
}
```